**Q: Quick taxonomy check: in Claude Managed Agents, which multiagent options move work off my agent, and which don't?**

There are three approaches in this beta feature, and two of them move work elsewhere.

- **Subagents:** the agent delegates tasks itself and reads what each subagent reports.
- **Dynamic workflows:** the agent writes a workflow, a program that runs many agents in the background and combines their results.
- **Advisor:** the agent consults an advisor model for guidance.

Subagents and workflows are the handoff mechanisms. The advisor is different, because the agent keeps doing the work and only receives guidance. On Amazon Bedrock, advisor models and the `multiagent_20261001` type, which combines all three approaches, are not available.